Section 9.4.2 of FDA-Clinical-Protocol-Template.md, in the anthropics/healthcare clinical-trial-protocol skill, asks how missing data will be handled for each primary endpoint, for example the type of imputation technique, if any, with justification. It also asks for the approach to outliers, nonadherence and loss to follow-up. Where there is more than one primary endpoint, or more than one analysis of a particular endpoint, the protocol must state the statistical adjustment used for Type I error criteria or give reasons why it was considered unnecessary.